# Handoff note: known limits of the Managed Agents shell prototype

**To:** the team building the product integration

The prototype drives a Claude Managed Agents session (beta) from a shell with `ant`, the Anthropic CLI. It opens `ant beta:sessions:events stream`, pauses, sends a prompt with `ant beta:sessions:events send`, and dispatches on each event's type. Each `$event` is one JSON line that a `--transform` has reduced to `type`, `text` and `err`:

```sh
case $(jq -r .type <<<"$event") in
  session.status_idle|session.status_terminated) break ;;
  session.error) printf '\n[Error: %s]\n' "$(jq -r '.err // "unknown"' <<<"$event")" ;;
  agent.message) jq -r '.text // empty' <<<"$event" ;;
esac
```

**Limit 1: three branches only.** Idle or terminated status stops the loop. An error is printed without stopping it, since the session may retry. Agent messages are echoed. No other event type is handled.

**Limit 2: idle is treated as finished.** An idle event can carry `stop_reason.type: requires_action`, for instance when a tool call is paused for approval. The prototype exits anyway, and someone answers the call by hand with `ant beta:sessions connect <session-id>`.

**Limit 3: the connection is assumed.** The `sleep 1` between opening the stream and sending exists because the stream command is silent when it connects. Without that pause, events emitted before the connection is up can be missed.

**Recommendation.** This loop suits demos and interactive exploration. The integration has three needs that belong in SDK code:

- reacting to `agent.tool_use` and `agent.custom_tool_use` events;
- reconnecting after a dropped stream;
- deduplicating streamed events against `events.list`.

`ant` stays useful for defining and inspecting agents and environments, while the application creates sessions and streams their events through the SDK.